A research preview MCP tunnel in claude.ai shows any one of three signs on its page: a **Beta** badge, a **Beta token**, or the absence of a **Connect tokens** section. If your Claude Enterprise organization already has such a tunnel, read the guidance titled "Upgrading from research preview" first, before you begin replacing the tunnel's certificate authority (CA).